**`response.parse()` and region errors in Python SDK v1.0**

`response.parse()` had to be awaited for `.with_raw_response` results on the async client starting with v1.0 of the Anthropic Python SDK, released August 20, 2026:

```python
parsed = await response.parse()
```

Here `response` is the result of an async `.with_raw_response` call. A second behavior change in that version concerned `AnthropicBedrock`. With no AWS region configured, it raised an error, whereas earlier versions had defaulted to `us-east-1`.